**Q: I found a Zoom Team Chat endpoint called "Perform operations on channels" and can't guess its scope from the name. I also want channel activity logs. What do these two use?**

A: "Perform operations on channels" uses `team_chat:update:archive_channels` or `team_chat:update:archive_channels:admin`, so its scope name refers to archiving although the endpoint's title doesn't. "List channel activity logs" uses only `team_chat:read:list_channel_activity_logs:admin`, and no version without the admin suffix is listed for it. Both pairings come from the granular OAuth scopes reference in the partner-built Zoom plugin for Claude, a file in the anthropics/knowledge-work-plugins repository that matches Zoom API endpoints to the scopes they use.